**Q: Just installed XMemo in Claude. Now what?**

The XMemo plugin includes a skill for this moment, named `get-started`. According to the plugin's listing in the Claude marketplace, it is meant to take a new XMemo user from install to a useful first result in under a minute. The skill is intended for users who have just installed or connected XMemo, who are new to it, or who ask what XMemo can do or how to start. XMemo is the user-owned memory that Claude shares with your other AI tools, and `get-started` is one of the plugin's six skills.